With the Batch API, a Claude Platform request gives up an immediate answer and gets a lower price. Each token is discounted by 50%, and tokens read from the prompt cache receive that discount too. Delivery can happen at any time inside a 24-hour window. Most other cost levers still work alongside batching, but three things do not combine with it: fast mode, message threads, and Claude Managed Agents sessions.